**`CLAUDE_CODE_USE_VERTEX` and its companion variables**

`CLAUDE_CODE_USE_VERTEX=1` enables Claude Code's integration with Google Cloud's Agent Platform (formerly Vertex AI) in a manual setup. Set it together with `CLOUD_ML_REGION` for the location and `ANTHROPIC_VERTEX_PROJECT_ID` for your GCP project ID. In Bash or Zsh:

```bash
export CLAUDE_CODE_USE_VERTEX=1
export CLOUD_ML_REGION=global
export ANTHROPIC_VERTEX_PROJECT_ID=YOUR-PROJECT-ID
```

An optional fourth variable, `ANTHROPIC_VERTEX_BASE_URL`, overrides the endpoint URL for custom endpoints or gateways, with a value such as `https://aiplatform.googleapis.com/v1`.